**Samples in the Claude Code interface gallery for mods**

A sample in the interface gallery for Claude Code mods is a snippet: the JavaScript for one element and anything nested inside it. It is not a whole mod. To try one, use a small mod whose `/gallery` command opens a pane, and find this line in the `ui.render` handler in `register.js`:

```javascript
return Text({ children: ['Plain text'] })
```

Paste the sample over the element so that it follows the `return` keyword, save the file, and run `/gallery` again to see it drawn.